`vaults.credentials.create`, under `client.beta` in the Python SDK, stores a Notion key for Claude Managed Agents (beta) in an existing `vault`, an end user's collection of credentials. This call limits substitution of the secret to `api.notion.com` and to headers.

```python
env_credential = client.beta.vaults.credentials.create(
    vault_id=vault.id,
    display_name="Notion API key for sandbox",
    auth={
        "type": "environment_variable",
        "secret_name": "NOTION_API_KEY",
        "secret_value": "ntn_your-secret-here",
        "networking": {
            "type": "limited",
            "allowed_hosts": ["api.notion.com"],
        },
        "injection_location": {"header": True},
    },
)
```

Although only `header` was sent, the response contains both `injection_location` fields with resolved values, as it always does: `header` is True and `body` is False.